The Workday Developer Agent plugin for Claude Code, which connects Claude Code to Workday's agent for Extend app development, includes four components:

- a skill that tells Claude when to delegate to the Developer Agent
- a local MCP server started through the Workday CLI (`wdcli`)
- a session start hook that checks whether Claude Code was opened in a Workday Extend project
- a `/dev-agent-doctor` command that checks the `wdcli` install, sign-in and IDE extension